**One workflow step, three CLI options**

Suppose a GitHub workflow should run Claude Code on `claude-sonnet-5`, stop after five conversation turns, and load an MCP configuration from a JSON file. These options do not need three separate inputs. In the `anthropics/claude-code-action` step of Claude Code GitHub Actions, all three flags sit side by side in one string, the value of `claude_args`.

```yaml
- uses: anthropics/claude-code-action@v1
  with:
    claude_args: "--max-turns 5 --model claude-sonnet-5 --mcp-config /path/to/config.json"
```